**A checklist for suspicious string-match failures**

Reading failed rows in an eval, a developer may find the right value sitting inside a markdown code fence, followed by a unit, written with a thousands separator, or introduced by a full sentence. Other rows differ only in capitalisation, in spacing, or in writing `4.0` where `4` was expected. None of these is a wrong answer from the Claude application. They are signs of an overly rigid exact-match or substring grader, which should normalise both sides.